ShipStatic is a plugin listed in the Claude marketplace, the directory of plugins on claude.com. The listing names ShipStatic as its maker, so the plugin and its developer share one name, and it carries the label "Anthropic verified". ShipStatic's description of the plugin is a single line: "Upload your HTML and get a link to share." In that account, an HTML upload goes in and a shareable link comes back.